**Pairing Claude with an embedding model in LlamaIndex**

Two models work together in the Claude Cookbook's March 2024 Python notebook on LlamaIndex ReAct agents. Claude Opus 5.5 serves as the LLM, while embeddings come from the Hugging Face model `BAAI/bge-base-en-v1.5`, loaded through `HuggingFaceEmbedding`. The notebook also picks a chunk size of 512. All three choices are recorded in one place, the `Settings` object from `llama_index.core`.

```python
from llama_index.embeddings.huggingface import HuggingFaceEmbedding
from llama_index.llms.anthropic import Anthropic
from llama_index.core import Settings

llm = Anthropic(model="claude-opus-5-5")
embed_model = HuggingFaceEmbedding(model_name="BAAI/bge-base-en-v1.5")

Settings.llm = llm
Settings.embed_model = embed_model
Settings.chunk_size = 512
```